Feedback on a plan can reach Claude as a single pasted answer, even when it covers several kinds of input. The user chooses among options, changes a schema, or leaves a comment on any claim or any line, all directly on the plan's page. One answer results from this work, and the user carries it back to Claude by pasting it. That is how the html-plan plugin handles replies, and the control that produces the answer is labelled **Respond**.